# Briefing: agents and feature work in the Aqua plugin

**Subject.** This briefing covers stages 5 and 6 of the AQUA workflow, provided by the Aqua plugin in the Claude plugin marketplace, and places them among the plugin's contents.

**What the plugin contains.** Its listing names `aqua`, `aqua-adapt`, `aqua-agents`, `aqua-deploy`, `aqua-discover` and `aqua-feature`. It also lists one hook, PreToolUse, described as running before a tool call. The two items discussed below are `aqua-agents` and `aqua-feature`.

**Stage 5: creating subagents.** The job of `aqua-agents` is to create the subagents for a project. It designs a small team, and three things are set for every agent on it:

1. The agent has one job.
2. The design names the skills that the agent uses.
3. The design names the tools that the agent may touch.

Once designed, the agents are written to this path:

```
.claude/agents
```

**Stage 6: building features.** In an AQUA project, `aqua-feature` builds either a feature or a change, and it sizes the work before anything else. Work judged to be a small change goes down a lean path under Ponytail, which the listing names as one foundation of Aqua's feature loop. Work judged to be a large feature gets more preparation, including research and at least 3 questions.